A clinic network's in-house lawyer sees that a business associate agreement (BAA) was signed with a new subcontractor through which protected health information (PHI) will flow. She wants to know whether the document describing patients' rights has kept up.

For a regulatory footprint that lists HIPAA, meaning a covered entity or business associate, the policy-monitor skill of the privacy-legal plugin in Anthropic's claude-for-legal repository compares saved outputs against the Notice of Privacy Practices (NPP), 45 C.F.R. § 164.520. The website privacy policy does not substitute for that notice, so both are checked. The sweep flags outputs that imply new uses or disclosures, new routine categories, or changes to patient-rights mechanics. Her case is the skill's own example: a BAA signed with a new subcontractor flowing PHI, with no matching NPP refresh, counts as a gap.